**What do I need to give Claude before it can map my course's prerequisites?**

*New to this. Do I have to upload lecture notes, slides and readings for the whole term first? My draft is pretty bare right now.*

No. The one required piece of context is the working syllabus, attached to your chat with Claude, for example as a PDF. A bare draft is fine, because a list of topics with their week numbers is enough for Claude to map which topics depend on which. If the course follows a particular book, mention it as well. That is optional, but it sharpens Claude's suggestions about other ways to order the topics.